**Why the condition subtracts one**

To have a reminder read during assistant turn 2, it must be appended once turn 1 is finished. That explains the subtraction in this Python line from an agent loop using Claude's advisor tool (beta, `advisor-tool-2026-03-01`):

```python
if turn == NUDGE_TURN - 1 and not advisor_called:
    messages.append({"role": "user", "content": NUDGE_TEXT})
```

The loop numbers turns from 1, `advisor_called` records whether the executor model has consulted the advisor, and `NUDGE_TEXT` holds the reminder. Arriving just before the second turn usually catches the executor oriented but still uncommitted to an approach. The application constant naming that target turn is `NUDGE_TURN`, 2 by default.